Feature coverage in the Message Batches API, which processes large volumes of Messages requests asynchronously, is close to that of the Messages API itself. Nearly all features work in a batch, and so do most beta features. The gaps are few: async tools are not available, and the API does not support `stream`, `speed`, `fallbacks`, `server_timeout_minutes`, or a `max_tokens` value of 0.